An hour into a debugging session, Hana disables a plugin that supplies an MCP server, using a shell command in another window. She asks Claude Code to pick up the change, but the server's tools stay in place and a warning appears where she expected a summary.

This is deliberate behavior of `/reload-plugins`. If a reload would add or remove a plugin MCP server or the `LSP` tool, and that change would invalidate the prompt cache, Claude Code does not apply it. It prints a line such as:

```text
This reload changes MCP tools (<server>) — your next message will re-read the whole conversation instead of using the cache. Run /reload-plugins --force to apply.
```

Hana has a choice. She can leave the session as it is and keep the cache, or she can type `/reload-plugins --force` to apply the reload anyway.